# Briefing: what the litigation-legal plugin keeps, where it comes from and why it matters

**Subject.** The litigation-legal plugin in Anthropic's claude-for-legal repository, and the configuration built by its `/cold-start-interview` skill.

**What it maintains.** The orientation given during setup lists four things. The practice profile covers risk calibration, privilege conventions and house style. The matter ledger is the file `_log.yaml`. Per-matter files hold chronologies, hold notices, histories and privilege logs. A work-product archive completes the set. The plugin records what it learns about the user's role, risk calibration or case theory, dispute landscape or production setup, and house conventions in a plain-text file that it reads each time, and the user can revise any answer afterward.

**Permitted inputs.** The skill directs Claude to build the practice profile from two sources only: what the user types and the documents the user uploads during the interview. It rules out `~/CLAUDE.md` in the home directory, personal Claude history, other conversations and practice facts picked up from ambient context. If the user mentioned a company or matter earlier in the same conversation, Claude is to ask before using it. The message to the user reads: "Nothing personal gets folded into your practice configuration unless you type it or approve it."

**Why the answers carry weight.** The skill offers an explanation for users who push back on the time setup takes. Every matter intake, portfolio status and brief draft reads from this configuration. Generic answers produce generic output, meaning a default risk matrix, a default citation style and a generic privilege-log format. The skill calls two inputs "especially load-bearing": the pivot fact, for firm-side users, and the seed documents, which are exemplars such as a brief in house style.